Luis, the Owner of a marketing agency's Claude Team organization, cut off access from the phone apps last week. Today a designer mentions that she opened the agency's workspace in her phone's browser, and that an alert still popped up on her screen. Luis suspects the block has failed.

Neither event shows a failure. The Mobile app restriction setting in Claude's Organization settings controls whether members reach their organization from the Claude mobile apps. It doesn't affect Claude on the web, and that includes Claude opened in a phone's browser. It doesn't affect Claude Desktop either. Push notifications may also still arrive.

Even with Block all mobile apps selected, Luis should expect that members can keep working in a browser on any device or in Claude Desktop, and that some may still see notifications on their phones.